A release manager notices that the daily-brief agent, from Anthropic's Claude Managed Agents quickstarts, runs every GitHub tool without asking for approval. He asks what stops a pull request description containing a planted instruction from making the agent change his code.

The quickstart's security notes start from that worry: the agent reads text other people wrote, and any of it can try to steer the agent. On GitHub, the control is the token. Setup asks for a fine-grained personal access token with read-only access (Contents: read, Pull requests: read) to the covered repositories.

Since the token is read-only, a planted instruction cannot write to a repository, even though no GitHub tool waits for approval. The protection depends on the release manager keeping the token read-only, which the README tells users to do.